`/discord:access` offers two ways to add a missing person in the Discord channel plugin for Claude Code:

```
/discord:access pair <code>
/discord:access allow <id>
```

With the first, the person DMs the bot and the user approves them by code. With the second, the user enables Developer Mode in Discord (User Settings → Advanced), right-clicks the person, chooses Copy User ID and passes that ID to `allow`. When the policy is already `allowlist`, the `/discord:configure` skill calls Copy User ID the clean path, with no need to reopen pairing.